**Our build image has Go 1.24. Good enough for the new Anthropic Go SDK?**

No. The Go SDK release for Claude API version `2026-10-21` requires Go 1.25 or later, so update the toolchain in your build image before you upgrade the dependency.

While you are in there, search the codebase for two identifiers: `vertex.DefaultVersion` and `bedrock.DefaultVersion`. Both are removed in this release, and any code that refers to them has to drop those references. If your service never mentions either name, that part costs you nothing, but the Go 1.25 minimum still applies.